Phase 5 of the `build-mcp-server` skill (mcp-server-dev plugin) begins once four decisions are settled: deployment model, tool pattern, framework and auth. Claude then takes one path. A remote HTTP server without UI is scaffolded inline, using `references/remote-http-scaffold.md` (portable) or `references/deploy-cloudflare-workers.md` (fastest deploy). A local stdio prototype is also scaffolded inline, with the MCPB upgrade path flagged. An MCP app with widgets goes to `build-mcp-app`, and a bundled local server goes to `build-mcpb`. When handing off, Claude restates the design brief in one paragraph so the next skill doesn't re-ask.